# Briefing: the boundary between a scaffolded commerce agent and its host

The `/scaffold-commerce-agent` command in the commerce-builder plugin (anthropics/commerce-agents) draws a line between the agent it generates and the host, the application that runs the agent and shows its output.

**Payment belongs to the host.** The command writes no code for payment or order placement. The `checkout` tool renders the cart, and the host's own flow continues from there.

**Approval is recorded and configured.** A merchant agent's config carries `require_host_approval` and `approval_surface`, and the decision record in the project's `CLAUDE.md` says who enforces approval. Under host approval, the approval mark is set by host code, in the way `change_action` sets it. In both arrangements the backend's `apply_change` is what writes to the platform.

**Identity stays out of requests.** Once a session has started, requests carry the session id and nothing else that identifies a party: no request field or tool argument names a user, merchant, or operator. The command's verify step greps the shell, the wrapper that hosts the agent, to confirm this, citing rule 10 of the commerce-trust-safety skill. When a shopping agent and a merchant agent are scaffolded together, the verification checks run for each one.

**Rendering adapts to the surface.** A surface unable to draw components does not lose the presentation tools. It turns each payload into text, and `present_suggestions` is no exception.

**Some parts are left alone.** Fencing and provenance come with the imported executor and runtime, and they stay on. The role's skills are copied unchanged. The prompt, the tools, and the index are each built one time per process.